**Q: Someone started a public code channel from our #payments channel, and nobody picked an environment for it. Does Claude Tag fall straight back to the workspace's environment?**

No. In Claude Tag, a public code channel, meaning a Slack channel dedicated to one piece of work, borrows the **Environment** setting of the channel it was started from when it has none of its own. In your case, sessions in the new channel use whatever environment is chosen on #payments. That lookup belongs to the first step of the order Claude follows, so it comes before channel rules, the workspace setting, the **Slack** page, and the organization's default. If the code channel has its own **Environment** setting, Claude uses that one.